Students can work out that they were handed the easier worksheet just by reading task headings that name a level of support. Tags such as "(Scaffolded)", "(Guided)" and "(Independent)" placed after Task 1, Task 2 and Task 3 give that away. For this reason, tasks on pages for the below-proficiency tier get numbers and no such tags. Claude follows this instruction under the asset framing rule of `k12-lesson-differentiation`, a lesson-tiering skill in the `anthropics/k12-teacher-skills` GitHub repository from Anthropic.